**Where to run, pause, change or delete a Desktop scheduled task**

Someone who has set up a recurring local job in Claude Code Desktop will eventually want to trigger it early, put it on hold, rewrite it, check past runs, inspect saved tool approvals, or remove it. All six actions live together on the task's detail page. Getting there takes three clicks: the **Code** tab, then the sidebar's **Scheduled** entry, then the task's own row in the list. If the sidebar says **Routines** instead, the app is showing the earlier name, and that entry is the one to click.